`DELETE /v1/compliance/apps/chats/{claude_chat_id}` is the Delete chat endpoint of the Compliance API, available to Claude Enterprise organizations. In the unified Claude experience, where a claude.ai chat can continue in a session in the cloud, almost all files that Claude gave the user are deleted along with the chat. Two exceptions apply. A file is kept when another chat or project in the organization uses it. Files that Claude gave before October 8, 2026, can also remain, whichever way the chat is deleted. The call needs the `delete:compliance_user_data` scope and is permanent.